Home inspectors upload photos of roofs and basements along with years of typed repair records, and the app's developer wants a written report back. The developer has two doubts: whether the pictures need a separate captioning step first, and whether the model can return a photo with the damage circled.

Claude Fable 5.2 (`claude-fable-5-2`) accepts both text and images as input, so the photos and records can go to the model directly. Its output is text only, which means it can write the report but the circled photo has to come from other software. The context window is 1M tokens. The maximum output is 128K tokens, which is the limit on the synchronous Messages API, so a single report has to fit within that length.